To confirm that a change works before a Claude Code session reports done, a team can use a helper that observes and reports but repairs nothing. Anthropic's AI-native SDLC playbook gives such a helper these instructions:

```
Start the app with make run. Exercise the changed behavior and the two
nearest neighboring flows. Report what you ran, what you saw, and any
behavior that does not match plan.md. Do not fix anything; report only.
```

The report therefore covers the commands run, the results seen and any mismatch with `plan.md`. Above the instructions, the frontmatter carries a `description`, `tools: Bash, Read` and `name: verifier`, and the subagent's file is `.claude/agents/verifier.md`.